**What does `/claude-for-msft-365-install:update-user-attrs` do?**

It sets per-user configuration for the Claude Office add-in, such as tokens and region overrides, by writing Azure AD extension attributes on individual user accounts. The command belongs to the `claude-for-msft-365-install` plugin in the anthropics/financial-services GitHub repository. That plugin is admin tooling for configuring the add-in to call your own cloud (Vertex AI, Bedrock, or an LLM gateway) instead of Anthropic's API. You would use this command when, for example, each person needs their own gateway API key, or one team belongs on a different GCP region. Install the plugin like this:

```bash
claude plugin marketplace add anthropics/financial-services
claude plugin install claude-for-msft-365-install@claude-for-financial-services
```